Unquoted numbers and the unquoted booleans `true` and `false` became valid attribute values in one Claude Desktop managed configuration key on 2026-12-29. The version that started accepting them was v20.10192.0. An administrator who writes a value such as `42` or `false` with no quotation marks is relying on that change, which applied to `otlpResourceAttributes`.